`tidy-inbox` is a skill that comes with MakeBox's Conversations & SMS for GoHighLevel plugin on the Claude marketplace. It marks GoHighLevel conversations as read or unread and stars or unstars them, working on a single conversation or on many. Changes are made after approval, and the skill does this without hiding messages that still need an answer.